**"Empty or malformed response" even though the status was a success**

*I thought a success status meant the summary went through. Compaction in Claude Desktop on third-party (3P) still failed with `API returned an empty or malformed response`.*

A success status isn't enough, because the body has to be a Messages API response too. Compaction shortens a conversation through a summary request sent via your LLM gateway. After certain streaming failures, such as a stream that stops partway, Claude Code sends that request again with the `stream` field set to `false`. The message means this non-streaming request came back with a success status and the wrong kind of body. Examples are an empty body, an HTML page, a stream of server-sent events, or JSON in another format.